**Analytics on Bedrock, Vertex and Foundry in host-managed Claude Code**

Analytics used to be switched off automatically for one kind of Claude Code deployment on Foundry, Vertex and Bedrock. The release of May 1, 2026, numbered 2.1.126, removed this automatic disabling. The change concerned host-managed deployments specifically, meaning the ones that use `CLAUDE_CODE_PROVIDER_MANAGED_BY_HOST`.